An engineering lead at an outdoor-gear retailer has been asked to put an AI assistant on the company's storefront before the holiday rush. Her team has never built one, and she wants a starting point other than an empty repository.

Anthropic launched a blueprint for building commerce agents on Claude that targets her situation. A commerce agent is an AI agent that helps people shop or helps a merchant run a store. According to Anthropic, the blueprint contains the harnesses, patterns and guardrails an engineering team needs to get a commerce agent running in days.

Anthropic released it alongside live demos for each vertical (retail, travel, telecom and ticketing) and an engineering deep-dive on how it was built, and timed the launch for holiday season planning. She can look at the retail demo first and read the deep-dive before assigning work.